**`--aws-sigv4` in a List Review Notices request**

The curl option `--aws-sigv4` signs a request with AWS SigV4, AWS's request-signing scheme. On Claude Platform on AWS, a call to the beta List Review Notices endpoint (`GET /v1/compliance/review/notices`, which lists Anthropic's compliance review notices) passes it this value:

```bash
--aws-sigv4 "aws:amz:$AWS_REGION:aws-external-anthropic"
```

The string contains the region from `$AWS_REGION` and ends in `aws-external-anthropic`. The AWS command does not include the `Authorization: Bearer $ANTHROPIC_API_KEY` header that the `api.anthropic.com` version of the same call sends.